Migration from Vertex AI to Claude Models on Google Cloud (Anthropic managed) begins with first-time setup (a Marketplace subscription, two services to enable and an Anthropic organization) and a grant of `roles/claude.user`. Next, replace the client, set the project and workspace ID, and change the `@` before the date in older model IDs to a hyphen. In Python, the beta client installs with `pip install -U "anthropic[google_cloud]"`:

```python
from anthropic import AnthropicGoogleCloud

client = AnthropicGoogleCloud(
    project="my-project",
    workspace_id="wrkspc_...",
)
```